**If my federation rule targets an admin service account, does the token get admin powers?**

*The rule's scope is `workspace:developer`, but the service account has the `admin` role. I'm worried the role wins.*

The role doesn't lift the token above its scope. In Workload Identity Federation, a rule's `oauth_scope` acts as a ceiling that the minted token can never exceed. What the token can actually do is the intersection of two things: the rule's scope and the target service account's role.

For your pairing of `workspace:developer` with an `admin` service account, the result is Claude API access in the rule's workspace and nothing more. The scope caps the token below what the role would allow.